**What made Atlassian choose Claude for its high-stakes workloads?**

Reliability. Per Anthropic's Atlassian case study, Atlassian assigned Claude to the workloads where a wrong answer costs the most. For Atlassian's reasoning tiers, Claude stood out in three ways: consistent instruction-following, strong handling of long context, and dependable tool orchestration. Sherif Mansour, Head of AI at Atlassian, said the company prioritizes reliability in enterprise workflows. In his words, "The Claude models are better at following complex instructions consistently and handling larger amounts of context without losing important details, especially where quality and trust matter a lot."